Nuro staff software engineer Kai Zhou told Anthropic, in an article dated August 7, 2026, "I use auto mode for 100 percent of my coding work." Auto mode is the Claude Code setting where a classifier, not the user, screens each command. Most of the time he opens three or four sessions in parallel and checks in when he needs to. His exception is work that touches other teams: when Claude Code reviews a Pull Request on his behalf, he returns to interactive mode and reviews each one before it goes out.